**Two PreModelSwitch hooks, one says allow, one says deny. Which wins?**

Deny wins. When several PreModelSwitch hooks in Claude Code disagree about a requested model switch, their `permissionDecision` values rank as `deny` > `ask` > `allow`. A single `"deny"` cancels the switch no matter what the other hooks return. With no `"deny"` present, an `"ask"` outranks any `"allow"`, so the user is prompted to confirm in an interactive `/model` command, while other surfaces such as `-p` mode, `/config`, and `set_model` requests treat that `"ask"` as a refusal. An `"allow"` from one hook therefore can't override a stricter answer from another. The PreModelSwitch event is available in Claude Code v2.1.251 and later.